A physician who also runs a small genomics research group hears that Anthropic has an application for life scientists. She asks whether it suits her lab's analyses and whether she could also lean on it when deciding how to diagnose or treat patients.

The application is Claude Science, which is in beta. Anthropic's product guide describes it as an application for every digital step of life science, built to run next to the scientist's data and to produce results that can be traced, reproduced, and defended. That description matches her lab work.

Her second use falls outside its purpose. The guide states: "Claude Science is intended for research use and is not designed for clinical or diagnostic decision-making." She can therefore consider Claude Science for her group's research questions and should keep it out of clinical and diagnostic decisions.